A wedding photographer created her Claude account using her Apple login. On the sign-in screen of Claude Duet for Mac she can't find any Apple button and wonders whether she needs a second account.

She can keep the account she has. Sign in with Apple isn't available in the Mac app, so someone who made their account with Apple signs in with the email address shown in their Claude account settings. She looks up that address, enters it in the app, clicks "Sign in" in the email she receives, and types the six-digit code into Claude Duet.

Email is also the fallback for a different problem. If Google blocks sign-in with a work account, the user signs in to Claude Duet for Mac with their email instead.